A runbook is due from the platform engineer at a catering-order software company. It must let a colleague go from the file Anthropic sent to real buckets that hold retained Claude prompts and responses.

The file is the Terraform module for Enterprise Frontier Safeguards (EFS) on Claude models on Google Cloud (Google managed), a beta (Preview) feature. The Anthropic account team sends it after approval. The runbook opens with the tools: Terraform 1.9 or later, `jq`, the `ant` CLI, and the gcloud CLI signed in with `gcloud auth login`.

Unpacking comes next, followed by checking the files as `module/cms-setup/README.md` describes:

```bash
mkdir module && tar -xf download.tar -C module
```

Once `main.tf` is saved next to the `module` folder, these commands create the buckets:

```bash
gcloud auth application-default login
terraform init
terraform plan -out=efs.plan
terraform apply efs.plan
```